The head of a small go-to-market group is weighing whether a bulk-analysis plugin for Claude would matter to her colleagues in sales, marketing, product and customer experience, and she wants to know what such teams do with it.

Rippit's listing on the Claude marketplace names exactly those groups: sales, marketing, product and CX (customer experience) teams. According to the listing, they use Rippit with Claude to catch risk early, to identify product bugs impacting key customers, to influence roadmap decisions, to track competitor moves, and to understand what customers are saying in their own words. Rippit is a data platform through which Claude can analyze every row of a large dataset. These uses are Rippit's own description of its customers' work, which she can compare with her teams' open questions.